**Briefing: AI agents and financial crime, as reported by Anthropic in October 2025**

This briefing summarizes what Anthropic's October 30, 2025 article "Building AI agents for financial services" says about fraud detection. An AI agent here is an autonomous system that carries out long-running tasks with little or no human intervention.

**The gap.** Financial institutions were catching only about 2% of global financial crime, according to the article. It says agents excel at spotting patterns that slip past human analysts because of sheer volume.

**The outside research.** Two findings come from McKinsey. First, institutions adopting AI agent workflows in fraud detection could generate productivity gains of 200 to 2,000 percent, a figure stated as a possibility rather than a measured result. Second, a single team member can effectively supervise more than 20 AI agents in financial crime-detection workflows.

**The deployment.** At Brex, a financial platform, Claude powers AI anomaly detection. Anthropic reports that the system reviews 100% of transactions. It also proactively groups related expenses, flags policy concerns, and gives financial professionals explanations with recommended actions.

**The caution.** Anthropic warns that implementing agents at banks and financial institutions is more complex than a typical enterprise deployment. Three things combine to cause this: complex financial contexts, regulatory requirements, and direct impact on customer outcomes. The result, in the article's words, is an environment where "thoroughness trumps speed."